Oleg is about to ship an MCP server to the analysts at his consultancy. Two worries nag him: the document id might not land in the right place in his template, and the function might return messages in a shape he didn't intend. He would rather not hear about either from a user.

Both checks belong in the MCP Inspector. His template is an MCP prompt, a server-defined set of messages with variables filled in on request. In the Inspector's Prompts section he selects it, supplies the required parameters and reads the generated messages. That lets him verify that variables such as `{doc_id}` are interpolated correctly and that the message structure is the expected one, all before the prompt is used in a real application.